Before provisioning anything, a sysadmin at a ferry operator wants a checklist for the machine that will approve or block employees' Claude requests. His usual template uses a self-signed certificate and whatever port is free.

That template fails for Inference hooks, the Claude Enterprise-only feature where Anthropic calls an organization's AI security server for allow or deny verdicts. Anthropic can reach the server only when all of these hold:

- The URL uses `https://` on port 443.
- The host is publicly routable.
- The host has an IPv4 address.
- The certificate validates against the public CA trust store.

IPv6 addresses may exist alongside the IPv4 one, but Anthropic connects over IPv4 even then, so that is the path his firewall must leave open. He replaces the self-signed certificate with a publicly trusted one and serves the endpoint on port 443.